Viewing a file, creating a new one and changing an existing one are common needs for an agent on the Claude API. Claude requests these operations as tool calls, and code that the developer runs carries them out. Anthropic's tool covering all three operations is the text editor. It belongs to the client-side group, the tools executed by the developer's application, and it comes with a reference implementation.